Customers of a custom bicycle frame configurator only see the final geometry advice. The backend, on Claude Sonnet 4.6 (`claude-sonnet-4-6`), receives a reasoning summary as well and blanks that text by hand before storing the conversation.

The Claude API can leave the text out itself. The `display` field of the `thinking` parameter sets what each `thinking` content block returns. With `"summarized"`, the block's `thinking` field holds a summary of the thinking. With `"omitted"`, that field is empty. The field can go with either `type: "adaptive"` or `type: "enabled"`, and Sonnet 4.6 supports both types:

```json
{"type": "adaptive", "display": "omitted"}
```

```json
{"type": "enabled", "budget_tokens": 4000, "display": "omitted"}
```

An empty block shouldn't be discarded. When the configurator continues the conversation, it passes the block back even though its `thinking` field has no text, by sending the response's `content` array unchanged as the `assistant` message.